**How StockPilot's CLAUDE.md treats requests to explain**

According to the CLAUDE.md of the StockPilot workshop (Code with Claude 2026, Workshop W5), explaining is where Claude Code adds the most value, and the file tells it to be generous. It lists ways to do so: walk through transcripts line by line, count tool calls by name, compute token costs, compare a part of the original "before" agent's prompt with the matching skill file, and draw the connection from the specific failure to the general principle.